Conductor is a listing in the plugins area of the Claude marketplace on claude.com, found at https://claude.com/marketplace/plugins/conductor. Its stated purpose is to "Analyze your brand presence and sentiment in AI." The listing describes Conductor as an MCP server, meaning a server that supplies a set of named tools for Claude to invoke, and it carries an "Add to Claude" link for adding the server to Claude.